To get prompt caching on every turn of a Claude message thread (beta server-side conversations on the Messages API, header `message-threads-2026-08-12`), you have to ask for it, since the thread does no caching on your behalf. One request-level setting has the API place a breakpoint on the last cacheable block in the `messages` of each request. Include it in the create request and in all continue requests, unchanged, because the thread treats it as a fixed field. That setting is the top-level `cache_control`.